**Side by side: the token endpoint and the dollar endpoint for Claude spend**

The Usage and Cost Analytics API describes an organization's Claude traffic in two units. A cost profile reads both endpoints over one date range.

| | Tokens | Dollars |
|---|---|---|
| Request | `GET /v1/organizations/analytics/usage` | `GET /v1/organizations/analytics/cost` |
| Profile grouping | `group_by[]=model` | `group_by[]=model`, `group_by[]=cost_type`, `group_by[]=token_type` |
| Result | token counts per row | `amount`, in cents, summed for spend |

**Setting the window.** The token read takes `starting_at` and `ending_at`, each placed on a UTC midnight, along with `limit=1000`. The dollar read then reuses that range. Learn the API's date limits, row paging and empty-result rules before the first query, because they shape every read.

```
GET /v1/organizations/analytics/usage?group_by[]=model&time_bucket_width=1d&starting_at=<UTC midnight>&ending_at=<UTC midnight>&limit=1000

GET /v1/organizations/analytics/cost?group_by[]=model&group_by[]=cost_type&group_by[]=token_type&starting_at=<same>&ending_at=<same>
```

**Choosing the grain.** In the first request, `time_bucket_width=1d` produces daily rows. Leave it out and each model gets a single row spanning the range. Besides `model`, the token endpoint groups on `api_key_id`, `workspace_id`, `service_tier` and `context_window`; a Claude Enterprise organization lacks the key, workspace and service tier splits.

**What comes back.** A token row reports generated text as `output_tokens` and divides input four ways:

- `uncached_input_tokens`
- `cache_read_input_tokens`
- `cache_creation.ephemeral_5m_input_tokens`, a cache-write count
- `cache_creation.ephemeral_1h_input_tokens`, the other cache-write count

The dollar endpoint accepts `group_by[]` several times in one request, as shown. Mind its unit: if the `amount` values add up to 48200, the spend is $482.00.